**If I build a lab-meeting slide in steps with AI, can the failed samples just be dropped after cleaning? And is the slide finished once the last step runs?**

No on both counts, at least in the drug-response slide example from Claude Academy's AI Fluency for Scientists (beta) course. There, the first step cleans the data and produces two outputs: a clean table and a list of removed samples. That list is carried forward to the fourth step, which drafts the slide, so the lab can see what was left out. What the fourth step produces is a draft slide. You, the scientist, read it before anyone else sees it.